To record which template a trial protocol is built on, and where that template came from, two values are written to `waypoints/intervention_metadata.json`. The path, either `assets/[name].md` or the path the user provided, goes in `protocol_template`. The origin, either "directory" or "user_provided", goes in `template_source`. A template picked from the assets folder is stored as follows:

```
"protocol_template": "assets/[name].md"
"template_source": "directory"
```

This storage rule belongs to Step 2, Clinical Protocol Foundation, of the clinical-trial-protocol skill for Claude Code in anthropics/healthcare.